**Tinyphone: an overview of the Claude plugin**

Tinyphone is a plugin listed in the Claude marketplace for managing iPhones within a family. Its listing describes the purpose in one line: Tinyphone "keeps only the apps you choose on a kid's or a parent's iPhone." The plugin depends on a Mac app, because the listing states that Tinyphone for Mac on macOS 27 is needed.

With the plugin added, a person can ask Claude to see or change four things on any phone: its mode, its apps, its websites and its Apple settings. The same person can also ask Claude to find a lost phone.

The plugin is made of a connector and a set of skills. The connector is itself called Tinyphone, and it connects to mcp.tinyphone.app. Each skill has a name and covers one topic. The skills include:

- tinyphone-cannot-do
- tinyphone-compare
- tinyphone-family-members
- tinyphone-focus-phone
- tinyphone-guided-access
- tinyphone-lost-phone

Cost depends on the number of phones and on the modes wanted. According to the listing, one phone is free. Adding more phones requires Tinyphone Pro, and so does having modes of one's own. Tinyphone Pro is bought with a single payment. A household that manages one child's iPhone and wants no modes of its own therefore stays on the free option, while a household that manages both a child's iPhone and a grandparent's iPhone needs Tinyphone Pro.